Before approving a pilot, an infrastructure lead at a logistics company asks her engineer two things about the agent sandboxes: which machine they physically run on, and which setups have actually been tried.

For the NVIDIA OpenShell self-hosted sandbox demo for Claude Managed Agents, in the anthropics/claude-quickstarts repository, the answers are short. The demo uses OpenShell's Docker driver. With that driver, each sandbox is a container on the same host as the OpenShell gateway, the local service that creates sandboxes and keeps their policies and logs.

The demo has only been run with the Docker driver. OpenShell also has Kubernetes and MicroVM drivers, but the demo has not been run on them and needs changes for either. To stay on the setup that has been run, the engineer should plan for one host carrying both the gateway and the session containers.